**Worked Example: Auditing Diabetes and Gastrointestinal Coding with the ICD-10 Connector in Claude**

An auditor has a set of coded records to review, some with diabetes diagnoses and some with inpatient gastrointestinal procedures. Her task belongs to the Clinical Documentation Improvement and Audit use case of the ICD-10 connector in Claude, in which auditors and CDI (Clinical Documentation Improvement) specialists check documentation for specificity and codes for appropriateness. The connector supplies the 2026 edition of ICD-10-CM (diagnoses) and ICD-10-PCS (inpatient procedures). As an individual Claude user, she opened ICD-10 Codes in the connectors directory and connected it to Claude.

**Step 1: List a category.** Several records describe diabetes due to an underlying condition, which is category E08. To see every code in it, she asks: "What ICD-10 codes exist in the category E08 for diabetes due to underlying condition?"

**Step 2: Look at complication severity.** Other records mention retinopathy. She needs the codes that separate one severity level from the next, so she types: "Search for diabetes codes with retinopathy complications - which codes distinguish between severity levels?" Description searches in the connector return only HIPAA-valid codes by default and leave out category headers, the shorter grouping codes that cannot be billed.

**Step 3: Move to procedures.** For the surgical records she reviews specificity by anatomical system: "Find all gastrointestinal resection procedures by body system. Are we coding to the appropriate specificity level?" Her prompt uses "resection", a root operation term, which suits ICD-10-PCS because that code set uses standardized terminology rather than common procedure names. Each ICD-10-PCS code has exactly 7 alphanumeric characters.